**Filtering a Managed Agents session for agent activity**

A developer who wants the agent's tool activity from a Managed Agents session can filter the Claude API's beta List Events endpoint (`GET /v1/sessions/{session_id}/events`) with `types[]` values `agent.tool_use`, `agent.tool_result`, `agent.mcp_tool_use`, `agent.mcp_tool_result` or `agent.custom_tool_use`. Three more types have `thread` in their names: `agent.thread_message_received`, `agent.thread_message_sent` and `agent.thread_context_compacted`. Adding `agent.message` and `agent.thinking` completes the group of ten event types whose names start with `agent.`.